A Claude Managed Agents beta session that has paused with `budget_reached` has hit its hard spending limit. It can continue once you change that limit or remove it. To impose such a limit in the first place, pass `budget` when creating the session. Write the amount in cents: a $5 cap is given as "500". Scheduled deployments have their own deployment budgets.